# Post-incident review: an accepted EFS bucket whose deliveries failed (Amazon Bedrock)

This fictional review concerns a platform, meaning a company that serves Claude to its own customers through Amazon Bedrock. It offers Enterprise Frontier Safeguards (EFS), which keeps retained prompts and responses in storage the customer controls. For this end customer, the platform held the S3 bucket and KMS key, so it had created them itself from AWS's bucket and key instructions.

**What happened.** The storage team built the bucket from its standard template. AWS accepted it, yet deliveries to it failed.

**Cause.** The template carried a bucket policy denying any upload that lacks an encryption header. That is one of two settings that AWS lets through but that make EFS deliveries fail. The other is an Object Lock default retention, and the team confirmed that none was set. An EFS bucket should have neither.

**Also found during the audit.**

- The template placed buckets in a central storage account. A platform that holds the bucket should use the AWS account that makes the requests, because in any other account its transcripts can lack its own system prompt and tool definitions.
- No S3 event notifications existed. They belong on `review-cases/` and `review-notices/`, so that no Safety Case goes unnoticed. Whoever holds the bucket and key reviews Safety Cases, which here meant the platform.

**Found correct.** The bucket's Region matched the Region of the end customer's Bedrock project. In both the bucket policy and the key policy, `aws:SourceAccount` held the platform's AWS account ID and not the end customer's.

**Actions.** The team wrote a separate EFS template that targets the requesting account, omits both failing settings and adds the two notifications.